Whether an employee may add the Claude sidebar to Google Docs, Sheets, and Slides alone, or has to wait for an admin, is settled on the Google side. The Marketplace settings chosen by the Google Workspace admin control it. Being on Pro, Max, Ultra, Team, or Enterprise makes someone eligible for the beta, but the plan has no bearing on the choice between personal and organization-wide installation of Claude for Google Workspace.